Connectors are the first setup step for the thread-to-decision workflow in Claude Cowork, where Claude turns long threads and email chains into decision log entries. A connector lets Claude work with one of your tools, so you add one for each tool you want Claude to use. Claude is more powerful when it works directly with your systems, and you remain in control of permissions and access.